Comments in a Claude Docs doc can be hidden from view and shown again with one combination, as long as focus is on one of the doc's own controls, for example after Escape. A typical sequence from within the text is Escape first, then Alt+Shift+C on Windows or Option+Shift+C on Mac. Hiding and showing share those same keys.